The developer of a hotel chat concierge runs two queries from 09:30 UTC on Monday to 09:30 UTC on Thursday. One asks for daily figures, the other for a single total. The daily figures don't sum to the total.

Rounding explains the gap. Claude Platform's Usage and Cost Analytics API (beta; `/v1/organizations/analytics/usage` and `/v1/organizations/analytics/cost`) rounds both ends of a range down to a UTC bucket boundary. A bucket is the time slice set by `time_bucket_width`. When no width is set, the ends round down to the hour. The `1d` query therefore covered midnight Monday to midnight Thursday, while the unbucketed query covered 09:00 to 09:00.

To compare two reads, put `starting_at` and `ending_at` on a boundary that neither read moves. Because one of these queries uses `1d` buckets, UTC midnight works for both, and the two then cover the same period.